The handover template at an escape room franchise has a line reading "Proof that the storage setting saved: ____." The developer of its hint-giving assistant was going to write "no error appeared."

The Claude Console offers better proof. After you save a workspace with a customer-owned bucket under Enterprise Frontier Safeguards (EFS, in beta), open the **Workspaces** page and look at that workspace's side panel. The save worked if **Case review by** reads **My organization**. Saving turns Anthropic Human Review off, which can take up to 2 hours.

When the field reads anything else, open the workspace on the **Data retention** page and click **Save** again, even though nothing has changed. Should that be impossible, or should **Case review by** still not read **My organization**, contact your Anthropic account team before sending real traffic.